**List the Claude models that don't retain prior-turn thinking unless told to, please.**

When a Claude API request leaves out the `clear_thinking_20251015` strategy, these models keep thinking only for the turn in progress:

- Claude Opus 4.1 and earlier
- Claude Sonnet 4.5 and earlier
- Claude Haiku 4.5 and earlier

No Fable or Mythos model belongs in this group. Claude Opus 4.5, Claude Sonnet 4.6, Claude Haiku 5.5 and the later models in each class keep all prior thinking instead. `clear_thinking_20251015` is thinking block clearing, a context editing strategy that overrides the default; it is in beta and needs the header `context-management-2025-06-27`.